**I assumed that headers I redact are also masked when my request hook reads them. Is that how the self-hosted Agent Proxy works?**

It isn't. Redaction applies to the checks the self-hosted Agent Proxy sends to Anthropic. The request hook, the executable named `request`, receives redacted headers with their real values, and it receives the session's `Authorization` header with its real value too.

The header block on the hook's standard input starts with `Host`, followed by the headers the session sent. Two kinds are left out: `Proxy-Authorization`, and any header listed in `SELF_HOSTED_AGENT_PROXY_STRIP_HEADERS`. When the session repeats a header, the hook sees a single line carrying the value that the proxy forwards.